A music teacher's booking site has an embedded video room, and students report that they can't get into their lessons. The contractor who built it needs a list of suspects.

The room uses the Zoom Video SDK UI Toolkit. In the partner-built Zoom plugin for Claude (anthropics/knowledge-work-plugins on GitHub), the UI Toolkit troubleshooting page names four common causes of a session that doesn't join. A JWT here is a JSON Web Token, the signed token the app supplies to join.

1. The `videoSDKJWT` value is missing or invalid.
2. The JWT has expired.
3. The app uses Meeting SDK credentials or a Meeting SDK signature instead of Video SDK credentials and a Video SDK JWT.
4. The session name or passcode does not match.

The contractor once built a Meeting SDK project, so she checks the third cause first and then works through the other three.